# Questions and answers: reading a Plugin version from the Claude Plugins API

**Who can call Create Plugin Version and get this object back?**
Only Claude Enterprise organizations have the Plugins API. It is unavailable to Claude Platform (Claude Console) organizations and to organizations with HIPAA readiness enabled.

**What does the call return?**
It returns a `BetaPluginVersion` object. Its `type` is always `plugin_version`, and it carries `id`, `plugin_id` and an RFC 3339 `created_at`.

**Which fields need a null check?**
Eight do: `components`, `content_scan`, `created_by`, `description`, `display_name`, `manifest_version`, `reach` and `release_notes`. A null `components` means the contents were not enumerated, a null `content_scan` means the version has not been scanned, and a null `created_by` means the uploader was not recorded. When set, `reach` is `remote`, `privileged` or `contained`.

**Is a 500-character column enough for `description`?**
No. The 500-character limit governs `description` in an uploaded manifest, and a description that the manifest takes from a `SKILL.md` is cut to its first 500 characters. The returned value can be longer: when the manifest's description is the first 500 characters of exactly one distinct skill `description` in `components`, that skill `description` is returned in its place.

**Why might `manifest_version` disagree with the manifest?**
The field is normalized for display, and two further cases apply. For a plugin synchronized from a repository, the `version` of its `marketplace.json` entry can stand in for the manifest's `version`. For any version stored before claude.ai began recording the field in August 2026, `manifest_version` is `null`.